**Decision guide: is this a job for `/written-consent` or for a person?**

The `/written-consent` skill in the corporate-legal plugin of Anthropic's claude-for-legal repository drafts unanimous written consents, which let a board or committee act without a meeting. It also states its own limits, and these settle who handles each question below.

**Does this action legally need board approval?** Ask the attorney. The skill does not make that determination.

**A director has an interest in the action. What should happen?** The skill flags the conflict and the attorney handles it. It gives no advice on director fiduciary duties or on resolving a conflict of interest.

**Is this a major transaction?** Bring in outside counsel. The skill does not replace their review, and it says of its scope warning on such actions that it "is genuine, not boilerplate."

**Is the draft ready to go out?** The skill supplies six review prompts for the reviewer to check before circulating. The resolution language must describe the action precisely, without vague approvals. The effective date must be correct, every required exhibit attached and referenced, and the authorised signatories correctly named. Any director conflicts must be disclosed or resolved, and for major actions outside counsel must have reviewed.

**Who sends it to the directors?** The attorney does, after review and by their own process. Circulation is outside the skill.

**Who keeps count of the signatures that come back?** You do, by hand or through your document management process. The skill's signatory checklist, its list of the directors who need to sign, is only a starting point for that work.